# Choosing among poll, push and webhook in MCP Events

The MCP Events extension (SEP-3415, created 2026-10-05, Final; protocol revision `2026-07-28` and later) delivers upstream occurrences to subscribed clients in three ways. Each event type names the ones it supports in its `delivery` field, which holds any non-empty subset of `"poll"`, `"push"` and `"webhook"`. None of the three is required.

**First, intersect.** Only the listed modes are candidates. When a client can use none of them, it cannot subscribe to that event type. An event type with `"delivery": ["poll"]`, for instance, is open only to clients that poll.

| Mode | Method | How it starts | Server state |
| - | - | - | - |
| Poll | `events/poll` | First poll with a `null` cursor | None required by the protocol |
| Push | `events/stream` | One long-lived request per subscription | Lasts as long as the request |
| Webhook | `events/subscribe` | Registering a callback URL | Reclaimed if the subscription expires |

**Poll** suits a server that cannot hold a connection per subscriber. Each call sends the event name, the arguments and a cursor, which is an opaque position marker defined by the server. No subscribe call precedes it.

**Push** suits a client that can keep a request open. Events come on the request's response stream over Streamable HTTP, or as notifications on stdout over stdio. The subscription ends when the request is closed or cancelled.

**Webhook** is meant for remote servers where a long-lived connection is impractical. The server POSTs each event to the registered URL as it occurs, so the client needs an endpoint that can receive the callback.

**Who decides.** Mode selection belongs to the client SDK, which also runs the delivery loop. The model takes no part in it and sees only the events that arrive.